**`io.modelcontextprotocol/logLevel` in modern MCP**

`io.modelcontextprotocol/logLevel` is the `_meta` key through which a client opts into logs in modern MCP, the 2026-07-28 revision. The client stamps it on each outgoing request:

```
_meta["io.modelcontextprotocol/logLevel"]
```

It takes the place of `logging/setLevel`, which is gone in this revision. A server MUST NOT emit `notifications/message` for a request that did not opt in. Logs produced while a request is being handled travel on that request's SSE response stream.